Rust 1.88 is the minimum version that the `rmcp` crate, the Model Context Protocol (MCP) SDK for Rust, declares. Building an MCP server with `rmcp` therefore requires Rust 1.88 or higher. The second requirement is Cargo, which needs no separate download because it comes with the Rust installation. These commands show what is installed:

```bash
rustc --version
cargo --version
```